Analysts at a patent-landscape startup watch a panel that adds a little worker icon every time their research job brings in another helper. The job is a multiagent session on Claude Managed Agents, and the panel sometimes shows more workers than the lead agent ever assigned tasks to.

The panel treats every `session.thread_created` webhook as a new subagent. That type has two triggers. It fires when the coordinator, the agent that delegates work, opens a new subagent thread. It also fires when the session's advisor is being consulted. Counting deliveries mixes the two cases together.

Because webhook payloads carry only the event type and resource IDs, the handler should use the event as a prompt to fetch current state, not as proof of a new helper. It should also dedupe on the top-level event `id`, since an endpoint can receive the same event more than once.